**How to add a plain-English rule to a moderation ruleset (Python)**

These steps follow the Claude Cookbook guide "Content policy enforcement with Claude", published August 13, 2026. A ruleset there is a JSON document of rules plus derived fields, which are values the model judges while it extracts facts from content. The functions below are the guide's own helpers from `engine.py` and `pipeline.py`, and the example policy is made up.

**1. Compile the sentence against the current ruleset.**

```python
addition = compile_single_rule(
    "Sign-up bonus offers greater than $1000 must be flagged for review, "
    "and in New Jersey they are blocked outright.",
    active,
    schema,
    context_schema,
)
```

**2. Build a new version.** Rulesets are versioned artifacts, so `active` stays untouched and the addition goes into a fresh document.

```python
active_v2 = {
    "derived_fields": {**active["derived_fields"], **addition["derived_fields"]},
    "rules": active["rules"] + addition["rules"],
    "uncompilable": active.get("uncompilable", []),
}
```

**3. Validate the merged document.** `validate_document` returns the errors it finds, so an empty result lets the assertion pass.

```python
assert not validate_document(active_v2, schema, context_schema)
```

**4. Extract again.** The addition brought a derived field with it, and fields extracted under the earlier version hold no value for that judgment. Pass the new version's derived fields to the extractor.

```python
fields_v2 = extract_fields(submission, schema, active_v2["derived_fields"], image_path=img_path)
```

**5. Evaluate and read the explanation.**

```python
context = {"country": "US", "state": "NJ", "channel": "display", "advertiser_tier": "managed"}
print(evaluate(active_v2["rules"], fields_v2, context).explain())
```

In the guide's run the new version held 24 rules. The synthetic BetPeak ad, which offers $1,500 in bonus bets, received `DECISION: BLOCK` for the New Jersey placement, with `custom_signup_bonus_over_1000_nj_block` among the rules that fired.